**No latency lever is exempt from the eval**

The eval, the test of results on an application's own workload, applies to every kind of Claude API latency lever. That includes request and display settings: caching, streaming and thinking display. These aim only to shorten the wait, or the part of it anyone sees, without changing what the model can do. That aim earns them first place in the default testing order, but it does not excuse them from being evaluated.